**Base64 or plain text: supplying documents and images on Bedrock**

A document supplied to the beta Managed Agents API on Amazon Bedrock can come as base64 (`BetaManagedAgentsBase64DocumentSource`) or as plain text (`BetaManagedAgentsPlainTextDocumentSource`). An image has only one option, base64 (`BetaManagedAgentsBase64ImageSource`). The two document choices make up `BetaManagedAgentsBedrockDocumentSource`, and the lone image choice is the only variant of `BetaManagedAgentsBedrockImageSource`.